While a protocol or study is still being planned, a clinical team often wants to know which sites are likely to meet its enrollment goals. Claude can help with that prediction through the Site Ranking service of the Medidata connector. Two conditions apply. The customer must subscribe to Medidata's Intelligent Trials/Study Feasibility application, and each query sent through Claude has to match the access that the subscription grants.